A logistics company runs agents that reroute shipments, and its dispatch service needs to tell which calls come from those agents. The team had planned to paste one shared password into every integration. On a self-hosted Claude Managed Agents server, agent identity fits this goal: the server signs agent tokens with a key that you provide.

Any `agent_identity.*` setting turns the feature on. From then on the server needs two things. One is `agent_identity.issuer` (environment variable `CMA_AGENT_IDENTITY__ISSUER`), the `https://` URL that tokens carry in their `iss` claim. The other is exactly one location for the signing key: `key_file`, `key_secret`, or `kms_key`.

```yaml
agent_identity:
  issuer: https://agents.example.com
  key_file: /etc/cma/signing-key.pem
```

Setting only an option such as `agent_identity.token_lifetime` also activates the feature, so the issuer and a key location become necessary then too.